Bull, Base and Bear cases let a private equity deal be compared across three sets of assumptions in one table. Six rows describe every case: revenue compound annual growth rate (CAGR), exit EBITDA margin, exit multiple, exit EBITDA, multiple on invested capital (MOIC) and internal rate of return (IRR). Building this table is the scenario analysis step of returns-analysis, a skill that Anthropic publishes in the GitHub repository anthropics/financial-services.